**Marking tumor and normal samples for variant calling**

Status 1 for the tumor and status 0 for the normal sample is how a tumor/normal pair appears in the example below. Both rows share one value in the `patient` column, and each also records a sample name, a lane and two FASTQ paths.

```csv
patient,sample,lane,fastq_1,fastq_2,status
patient1,tumor,L001,/abs/path/tumor_R1.fq.gz,/abs/path/tumor_R2.fq.gz,1
patient1,normal,L001,/abs/path/normal_R1.fq.gz,/abs/path/normal_R2.fq.gz,0
```

This CSV is the nf-core sarek samplesheet format shown in the `nextflow-development` skill, part of the Bio-Research plugin in anthropics/knowledge-work-plugins.